February 16, 2027, at 18:00 UTC (10 AM Pacific Time) is a cutoff for every organization that uses Auto mode in Claude Desktop on 3P, including deployments on Microsoft Foundry. Until then, actions that the model provider does not review are covered by a fallback review inside Claude Code, the software that runs Claude Desktop's sessions. In announcements, the provider's review appears as "server-side checks". The fallback that stops at the cutoff appears as "client-side checks", meaning Claude Code's built-in safety check.